**Claude Gateway on Google Cloud: the reference architecture**

Anthropic's anthropics/claude-code repository on GitHub is the home of Claude Code, the agentic coding tool that runs in a terminal. Inside it, the directory `examples/gateway/gcp` holds reference deployment artifacts for running Claude Gateway on Google Cloud (GCP). In this deployment the gateway's upstream is Agent Platform, the service formerly called Vertex AI.

The reference deployment is built from four parts:

- Cloud Run or GKE
- Cloud SQL for PostgreSQL
- Secret Manager
- service-account auth to Agent Platform

Two files in the directory concern the gateway itself. The `Dockerfile` defines the runtime image for the `claude gateway` binary. The file `gateway.yaml.example` is a template for the gateway's configuration, and it is shaped for GCP in two respects: its upstream is Agent Platform, and its identity provider (IdP) is Google Workspace.

Two Google names therefore appear in different roles. Agent Platform is the upstream, and the deployment authenticates to it with a service account. Google Workspace fills the IdP role in the config template.

Anthropic attaches a condition to all of this material. The files are provided as a working example rather than a supported production deployment, and anyone who uses them is expected to adapt them to their own environment.